**Waiting longer for a download confirmation**

*How do I give users more than 60 seconds to confirm a file download in an MCP App?*

Pass `timeout`, in milliseconds, in the second argument to `app.downloadFile`. It goes beside the request object and not inside it. The 60-second default is how long the MCP Apps SDK waits for a result, and Claude puts no time limit on its **Download file** dialog. This TypeScript call, where `app` is a connected `App` from `@modelcontextprotocol/ext-apps` 1.1.2 or later, waits ten minutes:

```ts
const { isError } = await app.downloadFile(
  {
    contents: [
      {
        type: "resource",
        resource: {
          uri: "file:///shopping-list.csv",
          mimeType: "text/csv",
          text: "item,quantity\nmilk,2\n"
        }
      }
    ]
  },
  { timeout: 600_000 }
);
```

If the SDK stops waiting, the promise rejects with a message that includes `Request timed out`, so catch that error as well.